**Briefing: the HealthEx plugin in the Claude marketplace**

HealthEx is a plugin, an add-on that links Claude to an outside source of data. The data in this case is a user's own health records. The plugin is listed in the Claude marketplace at claude.com/marketplace/plugins/healthex, under the tagline "Connect your health records for personalized insights", and its page carries an "Add to Claude" link that opens in a new tab.

The listing describes the plugin in one sentence: "HealthEx connects Claude to your health records, enabling personalized insights and proactive health management through secure data access." Two benefits are claimed there, personalized insights and proactive health management, along with one means of delivering them, secure data access. These are the listing's own claims about the product.

A tool is a named operation that a plugin makes available to Claude, and HealthEx supplies nine of them. In the order that the marketplace page gives, they are:

1. `get_health_records`
2. `get_medications`
3. `get_lab_results`
4. `get_vitals`
5. `get_allergies`
6. `get_immunizations`
7. `get_conditions`
8. `get_care_plan`
9. `search_health_data`

Eight of the nine names begin with `get_`. The first refers to health records in general, and the next seven each name a single category: medications, lab results, vitals, allergies, immunizations, conditions and the care plan. The ninth, `search_health_data`, is the only one whose name begins with `search_`.